A tutor has built dozens of quizzes as Claude artifacts and wants an inventory of them. He has been filling in a spreadsheet by hand with names and audience numbers. A Claude data export, requested from Settings > Privacy on the web app or Claude Desktop, supplies much of this: it lists artifacts with a link to each one. The list can also include details such as title, description, type, dates, view counts, and how many people each artifact is shared with.

It is not a backup. The export doesn't include the artifacts' text, files, saved data, comments, or earlier versions, nor files uploaded to artifacts. Anthropic is removing artifacts' saved data from exports, so until that change reaches his account, his export may still include that saved data.